A free product used by people outside your business, even one whose end users can't prompt the model, counts as **Customer use** in Anthropic's Verification Portal. When your own team is the only user of Claude, for coding help for example, the answer is **Internal use**. The portal can ask this for each linked organization, along with whether it processes protected health information (PHI), ahead of accepting the terms for Enterprise Frontier Safeguards, a Claude Platform beta.